**Simplest way to print Claude's output live in a Python script**

*Just want tokens showing up in my terminal as they come. Do I have to parse events myself?*

No parsing is needed. In the Anthropic Python SDK, open the stream with `client.messages.stream()` as a context manager and loop over `text_stream`, which yields pieces of text as they arrive:

```python
client = anthropic.Anthropic()

with client.messages.stream(
    max_tokens=1024,
    messages=[{"role": "user", "content": "Hello"}],
    model="claude-opus-5-6",
) as stream:
    for text in stream.text_stream:
        print(text, end="", flush=True)
```

This example calls `claude-opus-5-6` through the Messages API. Passing `end=""` stops `print` from adding a newline after every piece, and `flush=True` makes each piece appear in the terminal immediately.